**We'd like to trial a revised agent configuration and back out quickly if it disappoints. Can Claude Managed Agents do that without shipping new code?**

Yes, through versions. In Claude Managed Agents (beta), every update that changes an agent creates a new version on the server. A session can be pinned, meaning tied to one specific version, and choosing which version your sessions pin to is how you promote a change or roll it back without a deploy. The pin goes in the `agent` argument when you create the session. In Python, given an existing `client`, `agent` and `environment`:

```python
session = client.beta.sessions.create(
    agent={"type": "agent", "id": agent.id, "version": agent.version},
    environment_id=environment.id,
)
```

To promote, supply the newer version for new sessions. To roll back, supply the earlier one.